# Do and don't: running Claude Sonnet 5.6 behind a model gateway

These rules are for teams whose gateway forwards Messages API requests, picks a model per turn and adjusts an agent's tools.

**Do forward the complete history on every model switch.** This holds for routing, rollbacks and fallbacks. The API removes thinking blocks (stored reasoning) that the receiving model can't read and charges nothing for them.

**Don't assume reasoning flows both ways.** Claude Sonnet 5.6 inherits reasoning only from Claude Sonnet 5.5 or earlier, Claude Opus 5.5 or earlier, and Claude Haiku 5.5 or earlier. In the other direction, its reasoning reaches Claude Opus 5.6 alone. A conversation that moves from Sonnet 5.6 to Sonnet 5.5 therefore continues without those blocks.

**Do keep the blocks in your stored history.** When a conversation returns to Claude Sonnet 5.6, the model can read its own earlier thinking again.

**Don't filter a tool out of `tools` mid-conversation.** That is treated as an edit to earlier turns. Claude Sonnet 5.6 might still call the missing tool, even if the request returned no error. Send a `tool_removal` block, which is in beta.

**Do use the supported mid-conversation features.** Claude Sonnet 5.6 lets you add system messages partway through and, in beta, change tools.

**Don't treat Sonnet 5.6 as a separate rate-limit pool.** On the Claude API, it shares Claude Sonnet 5.5's rate limits, along with any custom limits.

**Do raise its share of traffic step by step.** The model has its own ramp limit, which matters for heavy loads.

**Don't count on Priority Tier.** Claude Sonnet 5.6 doesn't support it, so plan capacity without it even if you hold a commitment.